**Which starting model counts as a session pin**

At startup, Claude Code checks whether your Google Cloud project can use the models it plans to run on Agent Platform (formerly Vertex AI). To bypass that check for the default you are replacing and hold the corresponding alias on one version for a session, begin the session on a specific Opus or Sonnet version, such as by passing its ID to `--model`. Aliases pinned earlier are left at their existing versions. Passing a bare alias like `opus`, or an ID unknown to Claude Code, gives you no pinning behavior.